**Who decides that an Agent Skill is relevant**

A developer adding Agent Skills support might expect to write keyword detection or trigger matching in the harness, the agent software around the model. Most implementations skip that and let the model judge relevance from the catalog of skill names and descriptions, then load the skill that fits the task. A user can select a skill as well. Either way, the skill's full instructions enter the conversation context. That step is called activation, the second tier of progressive disclosure, in which skill content loads in stages as needed.